**Q: Our team figured the recommended approach is to put `disable-model-invocation: true` on every Claude Code slash command by default. Isn't that what the plugin-dev guidance suggests?**

It suggests the opposite. The field blocks the SlashCommand tool from invoking a command programmatically, and the frontmatter reference in the plugin-dev plugin's command-development skill advises using it sparingly because it limits Claude's autonomy. The reference adds two more practices. When you do set the field, document why in the command's comments. Its manual approval example does so with an HTML comment:

```markdown
<!--
MANUAL APPROVAL REQUIRED
This command requires human judgment and cannot be automated.
-->
```

It also recommends considering whether a command should exist at all if it must always be run manually.